**A help-center article that stops at the button**

Halfway through writing help articles for his wedding-seating planner, a solo developer notices a gap. He can describe every screen he coded, including the Claude button on the account page. Yet a planner who tested the app asked him about a page requesting her approval and about a message in her inbox, and he had written nothing on either.

The seating planner uses Linked billing in Claude Platform OAuth, and both items belong to its customer-facing side. Customers of a Linked billing app see an approval page, and they get emails. A developer who knows both can support the customers who ask about them, so his help center needs to cover the approval page and the emails too.

Those articles may need revising later. Claude Platform OAuth is a Beta Service: prerelease software whose behavior can change, and which might not be suitable for production use.